Automation, reporting and integrations are the uses that the Zoom plugin for Claude, in its App Types reference, matches to one Zoom app type in particular. Such work runs on a backend against the data in the developer's own account, with no user authorizing it or interacting with it, and webhooks and WebSockets can be added. The type that fits is Server-to-Server OAuth.